**Newer usually means more expensive. Will moving from Claude Fable 5.1 to Claude Fable 5.2 raise my per-token rates?**

It lowers them. Claude Fable 5.2 is $8 per million input tokens and $40 per million output tokens, against $10 and $50 for Claude Fable 5.1, which works out to 20% less on each side. The headline specifications match. Each model has a 1M-token context window, a 128K-token max output and a June 2026 knowledge cutoff. Both use always-on adaptive thinking, where the model decides how much to think, and both default the `effort` parameter that steers it to `high` on the Claude API. Fable 5.2 is the current Fable model, and Fable 5.1 is legacy.